Passing a full eval does not prove that a faster configuration can handle tomorrow's harder request. Dropping to lower effort or a smaller Claude model reduces the hardest problem an application can solve, known as its intelligence ceiling, and the eval may never reveal the loss. When optimizing latency on the Claude API, begin with changes that don't touch the model, including input token management, agent loop efficiency and shorter outputs. Turn to model, effort and thinking settings afterward. Only fast mode escapes this ordering, because it delivers the same Opus 5.5 at higher speed.